`inferenceVertexCredentialsFile` tells Claude Desktop on 3P where a Google Cloud credentials file sits on the device. To use it with a service-account key for Google Cloud's Agent Platform (formerly Vertex AI), create a service account in the project, grant it the Vertex AI User role, and download its JSON key. Distribute that file to a fixed path on each device with device-management tooling, then set the key to that path. The key file is a long-lived secret, so this method is not recommended for broad rollout.